**Q: I assume tres-import-contacts only takes the sheet that the TRES export skill produces. Is that right?**

No. The tres-import-contacts skill in the TRES Finance plugin for Claude Code accepts any CSV or XLSX that maps blockchain addresses to names. The exported sheet is the flow it was designed around, though. It forms the second half of the TRES contacts workflow: you first export unidentified addresses with the export-3rd-party-contacts skill, fill in names and tags, and then use tres-import-contacts to push those labels back into TRES. Two jobs fall outside its scope. It isn't meant to trigger for exporting or extracting unidentified addresses, which is the export skill's work, or for viewing or searching the existing address book.